`sandbox_egress_restricted` is an error code that the Claude API's Remove Plugin Installation Setting endpoint can return. It comes with HTTP status 403 and appears in the response body as the value of `error.details.error_code`. The endpoint, `DELETE /v1/organizations/plugins/{plugin_id}/installation_settings/{target}` in the Plugins API for Claude Enterprise organizations, can also return the general HTTP errors that any method may produce.